Four chores stand between a Pydantic class and a usable answer from Claude: transforming the class's schema, sending it as `output_config.format`, validating the response and parsing it. The Python SDK for the Claude API performs all four in one call:

```python
from pydantic import BaseModel
# ...

class Lead(BaseModel):
    plan_interest: str
    demo_requested: bool

client = Anthropic()

response = client.messages.parse(
    model="claude-opus-5-6",
    max_tokens=1024,
    messages=[{"role": "user", "content": "Extract the key information: John wants an Enterprise plan demo."}],
    output_format=Lead,
)
lead = response.parsed_output
```

The class goes in as `output_format`, and the parsed model comes back in `parsed_output`. For JSON outputs in Python, the recommended method is this one, `client.messages.parse()`.